Kenji creates his own linked checkouts with `git worktree add` so that he can fix bugs beside a long-running feature. His Claude Code status line script, which reads session JSON on stdin and prints the bar at the bottom of the screen, looks up `worktree.name`, and it always comes back blank.

He is reading the wrong field. The `worktree.*` fields are present only while the session is in a Claude Code worktree session. For a checkout made by hand, the field to read is `workspace.git_worktree`. It gives the git worktree name whenever the current directory is inside a linked worktree created with `git worktree add`, and it is populated for any git worktree. In the main working tree it is absent, so the script needs a fallback.

```bash
#!/bin/bash
jq -r '"tree: " + (.workspace.git_worktree // "main working tree")'
```